The engineers behind a food delivery app do most of their coordinating in Slack. They copy questions out of a channel, paste them into Claude along with bits of code, and carry the answers back. Their lead wants Claude present in the conversation, with access to the team's repository.

Claude Tag matches that wish: it is Claude working as a teammate in Slack. What Claude can use there is described by a Claude Tag Bundle, a named set of access, such as connectors and repositories, that Claude can use in a Slack channel or workspace.

For this team, a Bundle could gather the app's repository under one name for use in the engineering channel. To manage it by script, the Claude Tag API takes an Enterprise Admin API key, and the `write:claude_tag` scope (a permission on the key) allows changing a Bundle's repositories and attaching Bundles.